Marcus leads a team whose Python MCP server started with two tools and now has many more. The team's habit is to hook the server up to Claude after every change just to see whether a tool returns anything. As the server grows, that habit eats more of the day.

The MCP Inspector removes that step. Included in the Python MCP SDK and running in the browser, it lets developers test basic functionality without wiring the server to Claude or any other application, so development is much faster and more focused. It becomes essential as MCP servers get more complex. Each developer activates the project's Python environment, runs `mcp dev mcp_server.py` and tries tools one by one. The command now starts version 2 of the inspector, which requires Node.js 22.19 or later.